For salespeople who want to search, analyze and act on their conversations with clients while working inside Claude, the Claude marketplace lists a connector built for that job. It brings a user's sales conversations within reach of Claude, so that finding a conversation, examining it and acting on it all happen directly from Claude. The connector is named Attention, and its marketplace page offers an "Add to Claude" link.